A real-estate listings company runs a cleanup job for brokerages that have canceled. For one brokerage that used Enterprise Frontier Safeguards (EFS) on Claude Platform, the request to delete its user profile keeps being refused.

Two conditions can block the delete. The API refuses to delete a user profile until every workspace linked to that profile is archived, so a single unarchived workspace is enough to stop it. The developer should archive each linked workspace, after downloading needed files and results, since archiving can't be undone.

The second condition concerns storage. Archiving detaches the workspace's bucket. If a bucket was attached, the platform has to wait 3 hours, and the API refuses the delete until then. The cleanup job should schedule the delete request for 3 hours after archiving whenever the brokerage had a bucket attached.